**We have a Node-based container image, so I assumed the Claude apps gateway would run fine under Node. It exits right away. Did I miss a flag?**

The problem is the runtime. The Claude apps gateway exits at boot with `requires the native binary` when it's running under Node instead of the native binary, so the Node setup you assumed would work is the cause of the exit.

To fix it, install Claude Code with one of the standalone install methods. Then start the gateway from that native binary, and not through Node.